**Why the curly braces in py-spiffe's `fetch_svid(audience={"https://api.anthropic.com"})`? Looks like a typo to me.**

The braces are deliberate. In py-spiffe, the Python client for the SPIFFE Workload API, `audience` is a set of strings, so a single audience is written as a one-element set.

Fetching a JWT-SVID (the workload's signed SPIFFE token) for the Claude API takes three steps:

```python
from spiffe import JwtSource

jwt_source = JwtSource()


def fetch_jwt_svid() -> str:
    svid = jwt_source.fetch_svid(audience={"https://api.anthropic.com"})
    return svid.token
```

`JwtSource()` connects to the SPIRE Agent socket named by `SPIFFE_ENDPOINT_SOCKET`. `fetch_svid` requests the SVID for Anthropic's audience, and `svid.token` is the string to return. The Anthropic Python SDK can then use this function as its token provider.